**I thought attaching my own bucket switched off Anthropic's reviewers. Why am I getting `human_review_on_with_external_storage`?**

In the Admin API, attaching a customer-owned bucket for Enterprise Frontier Safeguards (beta) doesn't turn Anthropic Human Review off. You have to ask for that explicitly. Fix the error by setting `inference_data_privacy.human_review` to type `disabled` in the very request that attaches the bucket, as in this Python example:

```python
client = anthropic.Anthropic()

client.beta.organization.workspaces.update(
    "wrkspc_01AbCdEfGhJkLmNpQrStUvWx",
    inference_data_privacy={
        "safeguards_storage": {
            "type": "external",
            "external_storage_id": "estrg_01SDCCSbTxrXDpWc1phhtcfK",
        },
        "human_review": {"type": "disabled"},
    },
    betas=["efs-2026-10-01"],
)
```

A related code is `approval_required`. When `error.details.error_code` holds that value, you need Anthropic's approval to turn Human Review off.